# A pairing conversation about `sessions.create()` in Claude Managed Agents

Two engineers were writing the code that launches a session, meaning a single run of a hosted Claude Managed Agents agent. The agent was to work on a `github_repository` mount.

**Priya:** The create call came back with an error about the repo mount. Did we burn tokens finding that out?

**Tomás:** No. Creating a session resolves its resources, and a bad mount surfaces at that step, ahead of any token use. Fix the mount and create again.

**Priya:** Done, and this time it succeeded. So the container is up and the repo is sitting in it?

**Tomás:** That doesn't follow. Resolving resources is one thing and provisioning the sandbox is another. `sessions.create()` does the first, but it does not itself provision the sandbox, which is the container where the agent's tools execute.

**Priya:** Then I shouldn't log "sandbox ready" after the call returns.

**Tomás:** Right. "Session created, resources resolved" is what we can honestly say.

**Priya:** Next I send the kickoff. We want one deliverable, so `user.define_outcome` with a rubric, and after that I'll connect to the events.

**Tomás:** Swap those two. The event stream has to be open before the kickoff goes out. The same order applies when the kickoff is a `user.message`.

**Priya:** So the sequence is create, open the stream, then kick off.

**Tomás:** Yes, and put the error handling for mounts around the create call, because that is the step that reports a misconfigured one.